Readiness to use an AWS KMS key with Claude is checked at two levels. At the organization level, three things must already be true: customer-managed encryption keys (CMEK) are enabled, the Compliance API is switched on, and Anthropic has approved the organization for Access Transparency. At the personal level, the role varies by product, so a Claude Platform user must be an Organization Admin, while a Claude Enterprise user must be an Owner or Primary Owner.